Every Friday, Nadia asks the engineers at her startup to send her their Claude Code debug logs so she can pull out the lines about tool use and file writes. Half of them forget.

Those lines come from the company's policy mod, a plugin that runs code inside Claude Code and watches other mods. It has a `tool.call` hook, run for each tool call, and an `fs.write` hook, run for each `$.fs.write` call another mod makes. They currently write lines like this:

```javascript
$.ui.log('audit tool.call ' + e.tool, { to: 'debug' })
```

To send the audit lines somewhere other than the debug log, Nadia should call `$.http.fetch` from those same `tool.call` and `fs.write` hooks. The record can have gaps: if the worker thread that runs installed mods crashes three times, Claude Code can unload her mod until the user runs `/reload-plugins` or starts a new session.